**Q: What counts as a "game-changing" technology in Anthropic's bio-research plugin? Just the famous ones like CRISPR?**

CRISPR is on the list, but the list extends past the famous names. In the plugin's Optimization Function Selection skill, "Game-Changing" is the label for technologies that score high on both axes of the Technology Development framework: how widely they are used and how critical they are for the application.

The skill names GFP, CRISPR and AlphaFold as "the famous ones." It then adds lentiviral delivery, cell sorting and massively parallel sequencing. It describes the group as "Technologies we cannot imagine living without."